The response of `slack_workspaces.list()` in the Claude Tag API (beta, Claude Enterprise only; it manages Claude in Slack) has the shape `{"data": [...], "next_page": ...}`. Iterating over the Python SDK result fetches more pages as needed:

```python
import anthropic

client = anthropic.Anthropic()

for workspace in client.beta.organization.claude_tag.slack_workspaces.list():
    print(workspace.slack.workspace_id)
```

Every workspace has two identifiers. `slack.workspace_id`, such as `T01ABCD2EFG`, is Slack's own ID and the one to copy for channel setup. The `id` that begins with `slws_` is the API's ID and isn't the value that setup asks for.